**Q: I signed in without choosing a workspace, then ran Terraform. Where did the Anthropic provider act? And would a federation profile land in the same place?**

A login acts in the workspace picked at sign-in. You picked none, so the Anthropic Terraform provider used your organization's default workspace.

A federation profile works differently. It acts in its rule's workspace. When the rule covers several workspaces or all of them, the workspace comes from the `workspace_id` setting in the profile file itself, not from the provider block.

Both answers change if the token's only OAuth scope is `org:admin`. Such a login or federation token is an organization-level credential, as an Admin API key is, and a provider block that uses one can't set `workspace_id`.